**Defining subagents, loading plugins and configuring the sandbox from Python**

Each of these tasks has its own option on `ClaudeAgentOptions` in the Python Agent SDK. Subagents defined in code go into a dictionary with string keys and `AgentDefinition` values, passed as `agents`. Custom plugins stored at local paths are described by `SdkPluginConfig` entries in a list passed as `plugins`, which is empty (`[]`) unless filled. Sandbox behavior is set in code by handing a `SandboxSettings` value to `sandbox`. Both `agents` and `sandbox` are `None` when omitted.